Trust in a new AI reviewer is established before it acts alone: at Anthropic, by the company's own account, people sign off on such a reviewer's comments until they have confidence in it. These reviewers begin in shadow mode, meaning they assess changes but take no action. Anthropic's article "The path to an AI-native SDLC" adds that the equivalent feature in Claude Approvals (beta) is its observe-only mode.